The communication-style addendum, a block of writing guidance added to a prompt, mitigates a readability problem in Claude Fable 5. The problem arises in extended or agentic conversations, meaning those with many tool calls and a large working context. There the model can write text that is hard to follow in four ways: dense shorthand made of arrow chains, deep implementation detail, references to thinking that the user never saw, and phrasing that is overly technical.